**What did Satispay's engineers do with Claude Code day to day, and who decided whether they could use the more capable model?**

Anthropic's case study lists four uses at Satispay: writing new code, modifying existing services, navigating unfamiliar parts of the codebase, and running a Claude review pass before human review. Engineers picked the model themselves, reaching for Opus or Sonnet depending on the task, with full access to the 1M-token context window. Satispay managed spend at the budget level instead of per seat, so nobody had to pause in the middle of a task to justify choosing a more capable model.